**Q: My one-task tau2-bench smoke test came back with `Average Reward` 0.0. That means my setup is broken, doesn't it?**

No, a 0.0 is an acceptable result. The τ-bench setup guide in Anthropic's "Picking the Right Model" workshop defines success for the smoke test as the process exiting cleanly and printing the `Agent Performance Metrics` panel. tau2-bench scores a task pass/fail, and the guide says `Average Reward` will be 0.0 or 1.0 depending on the task draw. Either value is fine, because the purpose of the run is to confirm that the wiring works.

Treat the smoke test as a failure in only two cases: the process errors out, or no metrics panel appears.